`review-proposals`, a skill in the `commercial-legal` plugin of Anthropic's anthropics/claude-for-legal repository, handles the Reject and Defer options in the same way. When an attorney picks either one for a playbook update proposal from the playbook-monitor agent, Claude is instructed to log the decision and not modify the practice profile at `~/.claude/plugins/config/claude-for-legal/commercial-legal/CLAUDE.md`.